The QuickDesign skill has a multi-segment splitting rule for scripts whose speech needs more than 15 seconds, the longest duration Seedance 2.0 accepts. It first works out the total length and the number of segments:

```
total_seconds = ceil(total_words / 2)
segment_count = ceil(total_seconds / 15)
```

Words are then distributed among the segments at sentence or beat boundaries, never mid-sentence. Every segment receives its own tight duration, meaning half its word count rounded up to a whole second.